Locating the Y, U and V planes inside one frame buffer is a matter of offsets in the GTK rendering code that the Zoom plugin shows for the Zoom Video SDK on Linux. The V plane is found at `yuvData + width * height * 5/4` and the U plane at `yuvData + width * height`, and both are given `width / 2` as pitch. Y needs no offset: its pointer is `yuvData` and its pitch is `width`. These six values, ordered Y, U, V, are arguments to `SDL_UpdateYUVTexture` in `VideoRenderer::renderFrame`.